Claude Opus 4.8 became the default model for people running Claude Code through Bedrock, Vertex or Claude Platform on AWS. That switch covered those three platforms together, and anyone tracing when their cloud-hosted Claude Code sessions began defaulting to Opus 4.8 will find the change recorded in the changelog of the anthropics/claude-code repository under version 2.1.207.